**Order inside a `user` message: results, then text**

A `user` message in an async tool loop on the Claude Messages API can carry two things at once: `tool_result` blocks, including late results from slow calls first answered with `status: "running"`, and new text that the user wrote. When both are present, the tool results lead and the user's text follows them. In the sample Python async tool loop, `add_results` is the function to change so that it builds each `user` message in this order.